Two schoolteachers are engaged and hope to have children within a few years. They wonder whether their finances are in good enough shape for a wedding and a family, and whether retirement is being neglected along the way.

Questions like theirs fall under "Plan ahead with confidence", one of the uses described in the Claude marketplace listing for the Moneytree plugin. Moneytree connects to Claude and brings a user's finances into one place, where they can be explored by asking. The listing says that the plugin lets users know whether they're on track to stay financially healthy, and helps them prepare for the milestones that matter, "from marriage to kids to retirement". That range covers all three of the couple's concerns. With Moneytree added to Claude, either teacher can ask whether they are on track and begin preparing for each milestone in conversation.